**My product manager wants faster-feeling replies from our Claude Managed Agents assistant. Would adding incremental text put the correctness of our transcripts at risk?**

No. By default, a Managed Agents stream holds assistant text until the model request that produced it finishes, then emits it as one buffered `agent.message` event. Live previews are an opt-in addition that removes the visible wait: the client can render text while the model is still generating it.

The buffered `agent.message` remains the authoritative record whether previews are on or off. Your transcript code can keep saving those events and skip the preview events (`event_start` and `event_delta`) entirely, and it still gets a complete, correct stream. Only the display layer needs to change. Previews are best effort, so never store previewed text as final.